Taking over from a departed colleague, Owen inherits the administration of a consultancy's Claude organization. The handover note says someone adjusted how long chats are kept, but it doesn't say from what to what.

The Compliance API activity feed has the answer. Calling `GET /v1/compliance/activities` and looking at `claude_organization_settings_updated` activities, he can find an entry in `updates` whose type is `data_retention_periods`. It records a change to the organization's data retention periods. Unlike a simple toggle, its `current_value` (after the change) and `previous_value` (before it) are arrays of objects, or null. Each object in `current_value` has three fields: `data_type`, a numeric `duration`, and a `timescale`.

```json
{
  "type": "data_retention_periods",
  "current_value": [
    {"data_type": "chat", "duration": 6, "timescale": "month"}
  ]
}
```

Owen reads the array entry by entry, checking which kind of data each object covers.